**`OTEL_SERVICE_NAME` and `OTEL_RESOURCE_ATTRIBUTES`**

`OTEL_SERVICE_NAME` renames the service that a Claude Agent SDK agent reports, replacing the default `claude-code`, and `OTEL_RESOURCE_ATTRIBUTES` attaches further metadata such as version and environment. Both are applied as OpenTelemetry resource attributes on every span, metric and event the agent emits. In Python, pass them through the `env` argument of `ClaudeAgentOptions`, next to your exporter settings:

```python
options = ClaudeAgentOptions(
    env={
        # ... exporter configuration ...
        "OTEL_SERVICE_NAME": "support-triage-agent",
        "OTEL_RESOURCE_ATTRIBUTES": "service.version=1.4.0,deployment.environment=production",
    },
)
```